Partway through a conversation, an application may want to add a system message at that point in the history it sends to the Claude API. On models that support it, this is allowed without sending any beta header. Add an entry after the opening `user` message in the `messages` list and give it `role: "system"`, which makes it a mid-conversation system message.